Halfway through pricing a 200-person banquet, a catering-quote assistant in staging gets an HTTP 400. The developer has a long message list and no idea which entry caused it. The app uses Claude Fable 5.1 with Claude API compaction (beta) and has `thinking.block_binding.prefix_mismatch_behavior` set to `"error"`.

The error says a block is bound to a different conversation. That wording means a thinking block failed the prefix check, in which a model with preserved thinking compares resent reasoning with the conversation it came from. The start of the message gives the path of the first block that failed, so the developer can go straight to that spot in the request.

From there, the likely causes are the kept-thinking conditions: an edited, skipped or added message, a changed `system` or `tools`, or a compaction that ran on a model without preserved thinking.